A tool's result takes two hops to reach the agent in some Claude Managed Agents sessions. First it lands in the script that called the tool, a short program written by the agent. Then the script gives output, and the agent reads that. A client watching the session's events won't see this middle layer, since no event shows scripts or what they output. This routing belongs to sessions with async tools, a beta feature available on select models.